The `logLevel` setting and a custom `logger` act in sequence in the Anthropic TypeScript SDK (`@anthropic-ai/sdk`). First, `logLevel` decides which messages the SDK passes to your logger at all; its default is `'warn'`, which covers warnings and errors. After that, the logger applies a level of its own and may hide more. A message appears only when both filters allow it.

```typescript
import pino from "pino";

const client = new Anthropic({
  logger: pino({ level: "debug" }), // filter 2: the logger's level
  logLevel: "debug" // filter 1: what the SDK sends
});
```